**`claude remote-control` for Claude Code project threads**

The `claude remote-control` command makes a local folder available to threads from a Claude Code project (public beta). Run it in the folder the task needs and leave it running. It requires Claude Code v2.1.302 or later on that computer.

```bash
claude remote-control
```

In a git repository, the `--spawn worktree` option gives each thread there its own worktree instead of the folder itself:

```bash
claude remote-control --spawn worktree
```

A local thread stops if the command quits.